When a self-hosted Claude Managed Agents session answers messages but then sits at a tool call without any error, it may have no process available to run the call. Execution resumes once the call is run. One possible cause of a stall is a failure to mount the session's memory stores. The other thing to verify is that the session's environment is being polled by the process that runs tools like `bash`, which is called a worker.